Three pull requests are waiting for an engineering manager on Monday morning, and each calls for something different. The first she only needs to describe at a planning meeting. The second needs written feedback for a junior colleague. On the third she has a single worry about how errors are caught.

The `/pr` command in Claude Code serves all three. After loading a pull request with `/pr` and its URL, Claude Code can produce a focused review, draft review comments, verify a specific concern, or summarize the pull request. Her follow-up message says which one she wants. For the third she types:

```
> /pr https://github.com/example/api/pull/4471
> is the error handling solid?
```

For the other two she loads each URL the same way and asks for a summary or for draft comments. This depends on an authenticated GitHub CLI, set up by running `gh auth login` once.